The example 200 response of the Claude API's List Federation Rule Workspaces endpoint, which lists workspaces where a federation rule is enabled, shows six fields on each item of its `data` array:

```json
{
  "created_at": "2024-10-30T23:58:27.427722Z",
  "created_by_actor_id": "created_by_actor_id",
  "federation_rule_id": "federation_rule_id",
  "type": "federation_rule_workspace",
  "workspace_id": "workspace_id",
  "workspace_name": "workspace_name"
}
```

In this item, `created_at` is a timestamp and `type` has the value `"federation_rule_workspace"`.